A Zoom SDK result of 0 should not be treated as a failure: it often means success, and the SDK docs are the place to confirm it. The actual cross-platform errors start at 1, a generic error, followed by 2 for an invalid argument, 3 for an invalid token and 4 for a timeout. All five meanings, marked as valid on every platform, come from the SDK error code reference of the Zoom plugin in Anthropic's knowledge-work-plugins repository.